**Making "ask" the default answer for desktop tools**

To have a forgotten or future tool trigger a prompt instead of running silently, approve by exception. Four tools in Claude's computer toolset (beta, Python and TypeScript SDKs) leave the desktop unaffected and can pass; all others go to a person through your own `askUser` function:

```typescript
const NO_EFFECT = new Set(["screenshot", "zoom", "cursor_position", "wait"]);

async function confirm(ctx: BetaComputerConfirmContext): Promise<boolean> {
  return NO_EFFECT.has(ctx.member) || askUser(`Allow the "${ctx.member}" tool?`);
}
```

This is the fail-closed form of the `confirm` callable. The opposite form, which lists only the tools to ask about, approves everything that it doesn't name.